For a hiking-trail guide app, a developer wants to narrow which Claude workspaces may use the company's encryption key. The plan is to paste a new block at the bottom of the key's policy and leave the rest alone.

The change is a replacement, not an addition. In Anthropic's customer-managed encryption key (CMEK) setup on AWS, the workspace condition enters the AWS KMS key policy by swapping out the statement whose `Sid` is `AllowAnthropicCMEKCrypto`. The new version keeps that `Sid` and carries this condition, where a compartment ID identifies each allowed workspace:

```json
"Condition": {
  "StringEquals": {
    "kms:EncryptionContext:anthropic:org_uuid": ["<ORGANIZATION_UUID>"]
  },
  "StringEqualsIfExists": {
    "kms:EncryptionContext:anthropic:compartment_uuid": ["<COMPARTMENT_UUID>"]
  }
}
```

The developer fills in the Anthropic organization ID and the compartment ID of every workspace that uses the key. One check comes first: if the key already protects data, the replacement is not sufficient, because such a key needs one more statement.